A junior engineer on a pull-request review bot is asked to disconnect a departing client's Claude organization. He opens the customer list in the Claude Console, finds the client's usage row, and sees no link status and nothing to click for disconnecting.

His role explains it. On the User profiles page, which app owners use to manage customers linked through Claude Platform OAuth (beta), only members with the Admin role see the statuses and the **Unlink** action. A teammate with that role has to take the task in the Console.

That teammate sees one of three labels on a profile: **Linked** when it has an active connection, **Unlinked** when its connection has ended, and **Not linked** when it was never linked. **Unlink** on this page ends the profile's connections to all of the organization's apps, test apps included.